# Review: a plan for an inbox widget

Marco plans to ask Claude for iOS for a custom Home Screen widget, a beta feature on the Pro, Max, and Ultra plans. His notes follow, each with a reviewer's comment.

**"It uses my email app and my calendar app directly."**
Each widget can use only one connected app (a connector). To combine content from more apps, use a scheduled task.

**"It starts working as soon as I place it."**
A widget that uses a connected app, location, Claude, or an outside website waits for you to tap "Allow" in the Claude app. From then on it can use them even while the app is closed. Check your email service's terms too, because following them, including any limits on automated access, is your responsibility.

**"The Archive button just tidies the widget."**
Read the "Allow" sheet. "Can read and make changes" means that tapping a button can change things in the connected app, so the email can really be archived.

**"Tapping buttons can't affect my usage limits."**
Claude can check a widget's actions for safety, and these checks count toward your usage limits.

**"I can disconnect email for a weekend and lose nothing."**
Disconnecting the app or turning off its connector makes a widget that uses it lose its saved data. A version fed by a scheduled task loses its data if Claude also listed the email app in the widget. That task keeps running, and its last content returns after you reconnect and open the Claude app.

**"I'll send the link to my team."**
Sharing isn't possible in the app or on the web, and the copied link opens only for you. Each teammate can ask Claude for their own widget.